Pruning spent reminders from a conversation history looks like harmless cleanup, but one kind of message has to remain exactly as first sent. Even after it clears and no longer renders for Claude, each later Messages API request resends it byte-for-byte. The same message is restricted to text, with no room for `tool_addition` or `tool_removal` blocks, `output_config`, or `cache_control`. It is the turn-scoped system message, a `role: "system"` entry with `clear_at: "next_user_message"`, available on select models with the `mid-conversation-system-clear-at-2026-08-21` beta header.